Reading, updating and detaching a single attached resource all target the same URL in Claude Managed Agents (beta), so a raw HTTP client changes only the method. With `/v1/sessions/{session_id}/resources/{resource_id}` as the path, a read is `GET` (GetResource), an update is `POST` (UpdateResource), and taking the resource off the session is `DELETE` (DeleteResource). For an overview of everything attached to the session, the client calls `GET /v1/sessions/{session_id}/resources`, known as ListResources.